**Confirmation requests in Bedrock agent sessions**

A confirmation request is what your client answers when a tool call waits for approval in Claude Managed Agents on Amazon Bedrock (beta). The session waits with no time limit, until the client either responds or interrupts the session. Each confirmation must be sent in its own request. On AgentCore Runtime, which gives every session its own container, a long wait can outlast that container and the files in it.